A reseller of network-monitoring software asks its developer to "add Claude Mythos" to the product's Amazon Bedrock settings by Friday. The developer treats it as a matter of finding the right string.

Eligibility comes first. The Claude Mythos models have limited availability, and only organizations verified through Anthropic's verification programs, such as the Cyber Verification Program, can use them. The developer should find out whether the organization is verified before writing any code.

A verified organization calls them on the `bedrock-runtime` endpoint with an inference profile ID, meaning a routing prefix, a period and the base model ID. Claude Mythos 5.2 has the base ID `anthropic.claude-mythos-5-2` and is listed with `global`, `us` and `eu`, giving IDs such as `eu.anthropic.claude-mythos-5-2`. Claude Mythos 5.1 is `anthropic.claude-mythos-5-1` and is listed with `global` and `us` only.